The create call returned successfully, yet the agent never touched the contract templates that a legal-tech developer had attached from an S3 bucket. She looked for an error in the HTTP response and found nothing to explain it.

For Claude Managed Agents sessions on Amazon Bedrock (beta) that have an `s3_mount` or `s3_object` resource, she should look at the session's `session.error` events. In such a session, a create request with `initial_events` does not wait for the sandbox, so the session can exist even though the sandbox did not start. The `session.error` events report a mount that failed, a copy that failed, or a `working_directory` that cannot be created. They can report other causes too, so her handler should not assume that every such event concerns S3.